**Q: We use an off-the-shelf onboarding app that has no support for access tokens, and its Claude invites get rejected. Are we stuck?**

There's a way through. `POST /v1/organizations/invites` is a sensitive action in the Admin API, so API keys can't send it by default. A tool that can't send an access token is one of two situations for which an admin can make an exception; the other is an automated job that has to manage admins.

Ask an admin of your Claude Console organization to turn on **Allow API keys to perform sensitive actions** on the Security page. The cost is that someone who finds a leaked key could then perform sensitive actions too. Once the app is retired or can send an access token, and nothing else needs the setting, have it turned off.